**Fifty chats per app**

Fifty is the number of recent chats that the Claude Office add-in retains, and the count applies per Office app. Low storage is a further cause of loss, because the oldest chats are then removed automatically. Anyone who needs old conversations preserved is advised to make an export, which copies the add-in's data out of browser storage into a folder. The `export-data` command in Anthropic's `claude-for-msft-365-install` plugin describes both this retention behavior of the add-in's history and the export.